Twenty-three TypeScript types describe the data of Canopy, a JIRA-like project management app. Projects use `CreateProject`, `UpdateProject` and `Project`; issues use `CreateIssue`, `UpdateIssue`, `Issue` and `BulkUpdateIssues`; sprints use `CreateSprint`, `UpdateSprint` and `Sprint`. Boards have `BoardColumn`, `Board` and `UpdateBoard`, comments have `CreateComment` and `Comment`, and search has `SearchQuery` and `SearchResult`. The common group holds `IssueType`, `Priority`, `SprintStatus`, `StatusCategory`, `Pagination` and `ErrorResponse`.

```typescript
export type Pagination = z.infer<typeof schemas.PaginationSchema>;
```

All are exported from `shared/src/types.ts`, specified in the Canopy build plan in the archived anthropics/riv2025-long-horizon-coding-agent-demo repository.